A university's Mac administrator dislikes redeploying configuration profiles for small changes. His lab machines use a proxy, so each one carries a managed profile (a macOS configuration profile) with Claude Desktop's network proxy keys, which the Enterprise Admin Console can't set. He wants the relaunch and re-check timing to stay editable in the console, yet machines with a proxy-only profile ignore the console's `relaunchEnforcementHours` and use 24 hours.

Adding `forceLoginOrgUUID` to the profile solves this. With that key present, both `relaunchEnforcementHours` and `configRecheckIntervalMinutes` stay under the console's control. The key has a second effect that he should weigh first: it limits sign-in on the device to his organization. If he doesn't want that limit, he can instead set both timing keys in the profile itself.